**The Edit connection dialog**

The **Edit connection** dialog changes a Claude Tag credential's name or hosts after it has been saved. To open it, go to the connector's page, find the credential's row in the **Access from** table, open the **⋮** menu, and select **Edit**. Where the dialog permits host changes, the field is called **Allowed hosts**, rather than the **Allowed websites** label used in the original connect form.